Oleg inherited a Linux server from a teammate who left. He added the correct proxy address to `~/.claude/settings.json` there, yet his SSH session in Claude Desktop shows `The proxy setting isn’t a valid URL`.

Another file on the Linux remote machine may set the same variable, and its value can take precedence over the one in `settings.json`. The same applies when a session simply keeps failing after proxy or CA variables were added. From a terminal on his computer, Oleg lists the remote variables, using his own host in place of `devbox`:

```bash
ssh devbox env
```

If a proxy or CA variable appears, he changes it in the file that sets it, such as `~/.zshenv`, `/etc/environment` or `~/.bashrc`. Sessions get the new value after he quits Desktop and ends the processes of its remote helper program, which interrupts running tasks.